A platform administrator updates Claude Code across her team, and two plugins that had loaded fully before now report `path escapes plugin directory`. Nobody edited either plugin. One has a marketplace entry whose `commands` path points outside the plugin. The other declares a local-looking path that is a symlink to an outside folder.

Both match changes between versions. Before v2.1.251, Claude Code loaded a `commands` path declared in a marketplace entry even when it pointed outside the plugin directory. Before v2.1.257, the check on paths a plugin declares looked only at the path's spelling, so it didn't consider where a symlink leads.

Current builds drop such paths, except for symlinks the marketplace symlink rules allow, and load the rest of the plugin. The maintainers fix this by moving the file inside the plugin with a `./` relative path, or replacing the symlink with a copy.